**I sent a request from a session and got a 403. That proves my new Agent Proxy hook is working, yes?**

A 403 by itself isn't proof, because Anthropic's check can also produce one. To confirm that a request hook installed on the self-hosted Agent Proxy is active, send one request from a session that the hook should block or answer. Aim it at a path that doesn't exist or another safe target.

Then find that request's `agent_proxy_hook_answered` line in the proxy's log. Its `reason` should be `block` or `respond`, which shows that the hook handled the request.